What should the confirmation dialog say? A credit union's developer is adding a "Disband team" button for Claude Enterprise and wants the warning text to be accurate.

The button calls the Admin API's `DELETE /v1/organizations/rbac_groups/{rbac_group_id}` with an Enterprise Admin API key that has `write:rbac_groups`. The dialog has three things to state. Members of the group stay in their organizations. They lose the permissions that came from the roles attached to the group. A group spend limit, if one existed, stops applying to them.

```python
import anthropic

client = anthropic.Anthropic()
deleted_group = client.beta.organization.rbac_groups.delete(
    "rbac_group_01UvWxYzAbCdEfGhIjKlMn"
)
print(deleted_group.id)
```

This Python SDK call gets back the group's `id` with `type: "rbac_group_deleted"`. For groups provisioned by an identity provider (`source_type: "scim"`), the button should be hidden, because deleting one through the API returns 400.